Three kinds of difference count as breaking for the Anthropic Terraform provider: the changed provider rejects something, replaces something, or changes something that the provider built from the target branch did not. The test is relative, so what matters is how the head (the build with the change) departs from the base (the build without it) under Terraform's validate and plan. Any such difference causes a failure in tfcompat, the check that the `breaking-changes` CI job runs.